# Troubleshooting: model access on Amazon Bedrock from self-hosted Claude Managed Agents

This entry applies to a self-hosted Claude Managed Agents server whose settings file has `inference.provider` set to `bedrock`.

**Model calls are not permitted.** Confirm that the model is enabled in the AWS account. Then inspect the AWS identity that the server signs with. It needs both `bedrock:InvokeModel` and `bedrock:InvokeModelWithResponseStream`, covering the inference profiles in use as well as the models.

**Calls target the wrong family of inference profiles.** Agents name models by Claude API ID, for example `claude-opus-5-6`, and the server translates that ID. Its default on Bedrock is to prepend `us.anthropic.`, which names a cross-region inference profile. Change the family with `model_id_prefix`, or map one ID with `model_id_overrides`. The agent definition stays as it is.

```yaml
inference:
  provider: bedrock
  region: us-east-1
  model_id_prefix: global.anthropic.
  model_id_overrides:
    claude-opus-5-6: us.anthropic.claude-opus-5-6
```

Both IDs in an override must name the same model.

**An agent can't use a model newer than the server's release.** The server supports such models by reading Amazon Bedrock's model lists. That lookup requires `bedrock:ListFoundationModels` and `bedrock:ListInferenceProfiles` on resource `*`, so verify both grants. Also check whether `inference.list_models` is `false`, which turns the lookup off. A newer model might also need to be added to the server's settings.

**You don't want to grant the two list permissions.** Set `inference.list_models` to `false`, and the server skips reading the lists.